To learn when a Slack channel was set up for Claude Tag, a Terraform configuration can read one timestamp that applies no matter which route was used for the setup. The timestamp stays fixed while the channel keeps the same `id`. In the Anthropic Terraform provider it is the `created_at` attribute, a String that `anthropic_beta_claude_tag_slack_channels` returns for every channel in its read-only `items` list.